**Refusing a custom tool call whose permission is missing or unfamiliar (Managed Agents, Rust)**

A client cannot tell whether it may execute a custom tool when the `AgentCustomToolUse` event has no `evaluated_permission`, or has a value outside `Allow`, `Ask` and `Deny`. In Claude Managed Agents (beta) the right move is to leave the tool unexecuted. A Rust loop can stop there and report the call ID without closing the session, by returning an error made with `anthropic::Error::other`.

```rust
// Permission = BetaManagedAgentsAgentEvaluatedPermission
match &call.evaluated_permission {
    Some(Permission::Allow) => { /* run */ }
    Some(Permission::Ask) => { /* confirm */ }
    Some(Permission::Deny) => {}
    other => {
        let problem = format!("Not running {}: its permission is {other:?}", call.id);
        return Err(anthropic::Error::other(problem)); // the session stays open
    }
}
```